Enterprise Frontier Safeguards (EFS, in beta) has three starting points. A company that offers EFS to its customers creates or links an internal organization, a separate one for its staff's use of Claude. A company with no customers being served Claude follows the standard EFS setup on Claude Platform. A company whose customers' traffic runs on another platform begins by checking EFS availability.